Two replies to the same gardening question sit side by side on a developer's screen. One came from Claude Opus 4.8 in a Claude app, and the other came from her own plant-care chatbot, which calls `claude-opus-4-8` on the Claude API. She has been asking the app to recite its standing instructions and pasting the fragments into a notes file.

The guesswork is unnecessary, because Anthropic publishes those instructions. They are called the system prompt, and the one that Claude Opus 4.8 uses on claude.ai and the Claude apps appears in the system prompts release notes of the Claude Platform documentation:

https://platform.claude.com/docs/en/release-notes/system-prompts/overview#claude-opus-4-8

The `#claude-opus-4-8` anchor points to the entry for this model version. The published text is the prompt used on claude.ai and in the Claude apps, so she should read it with that scope in mind.